**Aspect-preserving resize in Claude vision**

Aspect-preserving resize is the step in which Claude shrinks an image sent through the Claude API while keeping its width-to-height ratio. Two model limits set the target. One caps the length of each side in pixels (the edge limit). The other caps the visual tokens the image may cost, at one token per 28×28 pixel patch (the visual token limit). Claude settles on the biggest proportional size that passes both checks together. The values of the two limits depend on whether the model is on the standard or the high-resolution tier.